**A script borrowed from another kind of organization**

Helene administers a Claude Enterprise organization for a publishing group. A friend at a software shop shared an invitation script that offers choices such as developer and billing, and she needs to adapt it for her editors.

The script calls the Claude API's Create Invite endpoint, `POST /v1/organizations/invites`, and the roles it accepts depend on the organization type. Her friend's choices belong to Console and API organizations. A Claude Enterprise organization accepts two roles, `user` and `managed`.

Scopes, the permissions that a key carries, also matter. Inviting someone with the `managed` role requires the `write:rbac_groups` scope in addition to `write:members`.

```json
{
  "email": "user@example.com",
  "role": "managed"
}
```

Helene trims the script's choices to `user` and `managed`, and she confirms that her key carries both scopes before sending a body like this one.